**Before I try html-plan on my own project, I'd love to look at a finished plan. Does the plugin come with a sample?**

It does. The html-plan community plugin includes a full example plan at this path:

```
skills/html-plan/examples/scheduled-send.html
```

The plugin's README points to `scheduled-send.html` as the file to see for a complete plan. An html-plan page is a single HTML page arranged as a tree of claims, with a Title and three levels that you open one at a time, so the example is the place to see that format filled in. The plugin is listed in the anthropics/claude-plugins-community GitHub repository, which is deprecated and will be archived and then deleted.